Spellbook, the Claude-powered contract drafting and review product, was being adopted fastest by in-house legal teams, according to Anthropic's case study. The reason given is that every contract these teams automate makes the businesses they support faster. CEO Scott Stevenson said of the in-house teams, "They were just waiting for something that actually worked."